**Solve Intelligence on Claude Opus 4.7**

Solve Intelligence said it benchmarks every frontier model on the hardest parts of patent work: multi-step reasoning over long technical documents, chemical structure recognition and complex diagram interpretation. Against that testing, it called Claude Opus 4.7 "a clear step up." The company said the model is how it keeps raising the bar across drafting, prosecution, search and litigation-grade claim charting.